**I tend to type things like "fix the bug" into Claude Code. Is there a better way to phrase requests?**

Make the request specific. That is one of Anthropic's tips for Claude Code beginners, and the example it gives starts from your exact phrase. Instead of:

```text
fix the bug
```

try:

```text
fix the login bug where users see a blank screen after entering wrong credentials
```

The second version tells Claude Code which area is affected (login), what users see (a blank screen) and what triggers it (entering wrong credentials).